**Q: I'm new to this. Why does CodeRabbit think linters and static analysis aren't enough for code review?**

Aravind Putrevu, Developer Relations Lead at CodeRabbit, answered this in Anthropic's case study on the company, whose code review platform uses Claude. He first described the situation teams were in: "Teams struggled with manual review bottlenecks, inconsistent quality checks, and growing technical debt." He did give existing tools credit, saying that basic linting, which he defined as automated checks for programming style and errors, and static analysis tools helped. Their limit, in his view, was that "they couldn't understand code context or provide nuanced feedback, unlike human reviewers."